**Q: Status summaries seem like internal paperwork to me, so I assume they have nothing to do with the comms log in the claude-for-legal legal-clinic plugin. Correct?**

Not for the client-facing kind. In Anthropic's legal-clinic plugin, `/status client` produces a status summary written for the client, and the `/client-comms-log` skill, which keeps each case's record of client contacts, lists it as an integration point. The guidance is to offer to log the summary when it is produced. The skill's stated reason is that "often these summaries go to clients." The word "often" matters: not every such summary is necessarily sent, and the guidance is an offer to log rather than an automatic entry.